**When a follow-up arrives late or stops being set**

If Claude Desktop on third-party (3P) was closed at the time Claude was meant to check back in a task, the check-in happens late, at the next opening of the app. If Claude can no longer arrange further check-ins in a task, the task may have reached 100 consecutive ones without any user message, which is the limit. Both behaviors belong to reminders, which Claude can set in tasks in the Claude tab from version 20.12914.0.